**Our "failed by us" metric is higher than the failures we actually returned**

*We count every tool call with an error result as one that our backend rejected. The numbers don't match our own logs. We use Claude Managed Agents with async tools. Bad counting, or a bug?*

The counting assumes too much. In a Managed Agents (beta) session with async tools, a call can carry an error result that your application never sent. The server may have closed the call, as it does at an interrupt. A denied call gets an error result too, and so does a built-in or MCP call that fails. When you see such a result and the work behind the call must not continue, stop that work in your own code.